Discovery followed by action is a shape that many agent workflows share: sources are found and then analyzed, or candidate URLs are surfaced and then retrieved in full. Claude Platform's Anthropic-provided tools are designed to work together across such stages. No agent is required to follow a fixed recipe, so the pieces may be mixed as the task requires. The usual starting points are the common tool combinations, among them web search with code execution, text editor with bash, and web search with web fetch.